**Q: How many thinking modes does the Claude beta Messages API have, and can I use any of them with any model?**

There are four. The `thinking` parameter takes a `BetaThinkingConfigParam`, which is one of `BetaThinkingConfigEnabled`, `BetaThinkingConfigDisabled`, `BetaThinkingConfigBetweenTools` or `BetaThinkingConfigAdaptive`. In plain terms, those are enabled, disabled, between-tools and adaptive.

You cannot assume that all four work everywhere. Which `type` values a request may use depends on the model, and so does the behavior when you leave `thinking` out of the request entirely. If you switch a working request to a different Claude model, check Anthropic's thinking documentation for that model, both for the values it accepts and for what omitting the parameter does.